Add 286 tokens to a cost estimate when a Claude API request with one or more tools goes to Claude Sonnet 5.5 or Claude Opus 5.5 with `tool_choice` set to `auto` or `none`. Under the same conditions, add 285 tokens for Claude Sonnet 5.6 or Claude Opus 5.6. The amount is billed along with the request's normal input and output tokens. It covers the tool use system prompt, which the API supplies on its own whenever `tools` is used.